**Q: I always figured everything in a Claude Code session moves along with it when I background it. So why is a dialog listing things that will stop?**

Some work can't move to the background session, and the `Background this session?` dialog that appears after you press `←` is the warning. A running monitor is one example. In that case the dialog names the background work Claude Code would stop and, separately, counts the tasks that carry over.

Automatic artifact replies also trigger the dialog. If Claude is replying to comments on an artifact on its own, those replies stop when you background anyway. A dynamic workflow with running subagents triggers it too.

Run `/tasks` to review what's running, then confirm or choose `Stay` to let the work finish. Backgrounded sessions appear in agent view, which is in research preview.